**Claude Tag session transcripts**

A session transcript is the record Anthropic keeps for each Claude Tag session. Claude Tag is Claude working inside a team's Slack channels, and a session is the working context that handles a task, for example in a thread. For a thread's session, the transcript holds everything Claude read and said in that thread. Deleting messages or the thread in Slack does not remove them from the transcript. Organizations on the Enterprise plan with the Compliance API enabled can read transcripts through that API.